A continuous improvement lead has to justify each new tool with a number. He asks which plant figure should improve once the data from different systems is merged, and he can't find one to attach.

The data-consolidate skill in the Claude for Manufacturing plugin describes its metric as enabling only. It does not move a plant number by itself, and it is measured by whether downstream skills can run.

Those downstream skills are `quote-build`, `daily-production-report` and every reporting skill. They read the dataset that data-consolidate produces rather than the raw sources. That dependence carries a warning: if the join is wrong, those skills are wrong in ways that are hard to debug. The lead's measure for this skill is therefore whether quoting and reporting can run on the consolidated dataset.